Kavita Yilmaz is the only engineer at a small bookkeeping startup. Her error tracker shows many kinds of failures. She suspects some of them share a cause, and she has time to fix only a few this week.

According to its listing in the Claude plugin marketplace, the Sentry plugin for Claude Code addresses both halves of her problem. For finding causes, it offers automatic pattern detection across error types, along with root cause investigation that comes with actionable fix suggestions. For choosing an order of work, it quantifies user impact and prioritizes issues by severity, which the listing describes as "helping you focus on what matters most."

Kavita would connect the plugin to her Sentry environment and put her questions in natural language from within Claude Code.